For a slow CockroachDB query, a Claude Code user can type "Analyze the EXPLAIN plan for this slow query and suggest indexes". Schema work has the examples "Review my schema for write hotspot risks" and "List all tables in my database and describe their schemas", while deployment planning has "Help me plan a multi-region deployment for this cluster". Each of these is a suggested prompt in the Claude plugin marketplace listing for the CockroachDB plugin for Claude Code.